**Playlist scopes in Zoom Video Management**

Four Zoom Video Management endpoints act on playlists themselves: Create a playlist, List playlists, Update playlist and Delete playlist. The partner-built Zoom plugin in anthropics/knowledge-work-plugins records their granular OAuth scopes in its oauth skill reference as follows, with every scope also listed in an `:admin` form such as `video_mgmt:write:playlist:admin`.

```
Create a playlist   video_mgmt:write:playlist
List playlists      video_mgmt:read:list_playlists
Update playlist     video_mgmt:update:playlist
Delete playlist     video_mgmt:delete:playlist
```